**Message: `worktree removal failed, kept: <path>`**

`worktree removal failed, kept: <path>` appears in the terminal running `claude remote-control` when Claude Code cleans up a session's worktree that a `WorktreeCreate` hook created and the directory is kept on disk. Two situations produce it. One is that no `WorktreeRemove` hook is configured. The other is that the `WorktreeRemove` hook exited with a non-zero code and the directory at `worktree_path` still existed afterward.